To look up article groups on the ADITUS Evo event platform, an AI assistant can use `get_article_groups`, fetch one group with `get_article_groups_by_id`, or read its article layout with `get_article_groups_by_id_article_layout`. For an access classification, `get_access_classifications_by_id_article_assignments` retrieves article assignments and `get_access_classifications_by_id_timeslots` retrieves timeslots. These five read tools are among those named in the Claude marketplace listing for ADITUS Evo, the MCP connector for that platform.